# Worked example: a billing problem that becomes an escalation

This hypothetical case uses the /draft-response skill from the customer-support plugin in Anthropic's knowledge-work-plugins repository. The agent starts with one of the skill's own sample commands:

```
/draft-response Customer hit a billing error and wants a resolution ASAP
```

**The first reply.** The skill's billing or account template begins by acknowledging that billing issues need prompt attention. It explains factually what happened and how the account is affected, for instance in charges or access, and lists the fixing actions with a timeline. Suppose the cause is unclear. The agent skips the wording for an immediate fix, which says the issue is corrected and when the change will show, and uses the other option: "I'm escalating this to our billing team and will have an update for you by [specific date]."

**The customer threatens to cancel.** That threat is one of the skill's five reasons to escalate to a manager, and a threat to significantly downsell counts the same way. The other four are a request for a policy exception the agent can't authorize, an issue unresolved for longer than the SLA (service-level agreement) allows, a request for direct contact with leadership, and an agent error that needs senior involvement.

**The internal write-up.** The agent opens with the line `ESCALATION: [Customer Name] — [One-line summary]` and completes six fields. Urgency is set to Critical, High or Medium. Customer impact describes what is broken for the customer, here the billing error. History gives 2-3 sentences of background. "What I've tried" records the handoff to the billing team, "What I need" names the specific help or decision wanted from the manager, and Deadline says when it must be resolved.